**Interface spec: three buttons for an operator console**

This console supervises sessions in Claude Managed Agents (beta) that run an outcome: a task defined by a `user.define_outcome` event and graded against a rubric until a terminal result. Each button sends one event, and each must respect the session's state.

**Add note** sends `user.message`. It is an optional nudge to the agent's direction while work is in progress.
- Disable it when the session is paused at its budget (`budget_reached`). Only settle events are accepted there, and the message returns a 400.
- Disable it at `stop_reason: requires_action`, where the session is waiting on the client and the same 400 applies. For sessions that use async tools, the button may stay on in this state, because the steering message is usually accepted. "Usually" is not a guarantee, so keep the error handling.

**Stop** sends `user.interrupt`. The current outcome pauses with `result: "interrupted"`, and the session becomes `idle`, able to take a new outcome or a conversational turn.
- Do not show "Stopped" just because the request went through. During a `budget_reached` pause the platform accepts the interrupt and ignores it, leaving the outcome active. Show "Stopped" once the `interrupted` result appears.

**Start next task** sends another `user.define_outcome`.
- Enable it only after the current outcome has emitted a terminal `span.outcome_evaluation_end`: `satisfied`, `max_iterations_reached`, `failed` or `interrupted`. A session runs a single outcome at a time.
- Keep it off at `requires_action` and at `budget_reached`, since a chained outcome is a 400 in both states.